**Why the long investigation no longer starts by itself**

Nadia is a product analyst who uses Claude Code to compare charting libraries. In the past, a broad question sometimes led Claude to begin an extensive research run without being asked. After updating in July 2026, she asked a similarly broad question and no such run began.

Nothing was broken. Claude Code 2.1.218 (July 22, 2026) changed `/deep-research` to start only when invoked manually, and Claude no longer launched it on its own. The decision to begin one moved entirely to the user.

When Nadia wants the in-depth treatment for her library comparison, she has to invoke the command herself:

```
/deep-research
```

Rewording her question more broadly will not make Claude launch it.